**Inherited on/off value after Claude Tag channel removal**

Channel removal in the Claude Tag API (beta, Claude Enterprise organizations only) leaves a Slack channel with no settings of its own. The channel then inherits whether Claude is on, for example from its Slack workspace, and removal doesn't alter that inherited value. With an inherited value of off, Claude stays off. With a value of on, Claude answers on its next mention, and that mention sets the channel up again with a new ID, no settings of its own, and none of the deleted memory.